Ravi wants a chat message posted to his consulting team after every Plugin upload, saying what was uploaded, by whom and when. His first draft crashed on an empty value.

The response of Create Plugin Version (`POST /v1/organizations/plugins/{plugin_id}/versions`, in the Claude Plugins API for Claude Enterprise organizations) carries the data. It is a `PluginVersion` object whose `type` is always `plugin_version`, with `id`, `plugin_id` and an RFC 3339 `created_at`.

The remaining fields can be null. `components` is null when not enumerated, `content_scan` when the version has not been scanned, and `created_by` when the uploader was not recorded. `description`, `display_name`, `manifest_version` and `release_notes` can be null as well. `reach`, which says how far the version reaches, is `remote`, `privileged`, `contained` or null. Ravi checks each of these for null before building the message.